**Q: I always thought an MCP server had to be a separate program. Do I need to run one just to expose a couple of Python functions through the Agent SDK?**

No separate program is needed. The Claude Agent SDK for Python has `create_sdk_mcp_server()`, which creates an in-process MCP (Model Context Protocol) server that runs within your Python application.

```python
def create_sdk_mcp_server(
    name: str,
    version: str = "1.0.0",
    tools: list[SdkMcpTool[Any]] | None = None
) -> McpSdkServerConfig
```

`name` is a unique identifier for the server and has no default. `version` is the server version string, `"1.0.0"` unless you change it. `tools` takes a list of functions created with the `@tool` decorator and defaults to `None`. The call returns an `McpSdkServerConfig` object, which you pass to `mcp_servers` in `ClaudeAgentOptions`, the SDK's configuration object.